**Q: Once the company rows are filled in, what summary figures does Claude put underneath with the comps-analysis skill? I'd like the actual Excel formulas.**

It adds a five-row statistics block after the company data. The comps-analysis skill in Anthropic's anthropics/financial-services repository marks this as critical for all comparable metrics, meaning ratios, margins, growth rates and multiples. For the example range B7:B9, the formulas are:

```
- Maximum: =MAX(B7:B9)
- 75th Percentile: =QUARTILE(B7:B9,3)
- Median: =MEDIAN(B7:B9)
- 25th Percentile: =QUARTILE(B7:B9,1)
- Minimum: =MIN(B7:B9)
```

The rows run from highest to lowest. `QUARTILE` with a second argument of 3 gives the 75th percentile, and with 1 it gives the 25th percentile.